A bedtime-story app on Claude Opus 4.6 lets a parent tap "wind down" midway, and the code then rebuilds the whole history with calmer instructions. Its developer is preparing for Claude Fable 5.2 and wonders which upgrade steps concern him.

The extra steps for older Opus models come in four groups: Claude Opus 4.7, 4.6, 4.5 and 4.1, each "or earlier." They are cumulative, so every group that includes the current model applies. For Claude Opus 4.6 that means the 4.7 and 4.6 groups; code on Claude Opus 4.1 would need all four.

The group for Claude Opus 4.7 or earlier has two steps. Any context-window beta header is removed. Code that rebuilds the history to update instructions sends a mid-conversation system message instead, so "wind down" adds the new instructions without rewriting earlier turns. The steps for moving from Claude Opus 4.8 and Claude Opus 5 apply too.